On a greenhouse-sensor platform, an agent prints months of readings with one shell command. The application forwards all of it to Claude, and the request is refused. The developer had expected the excess to be clipped automatically.

The agent uses the bash tool, where the application runs Claude's commands and returns output in a `tool_result` block. The Claude API does not truncate tool results. A request that is too large is rejected, so shortening has to happen in the application before the output is sent. In Python:

```python
def truncate_output(output, max_lines=100):
    lines = output.split("\n")
    if len(lines) > max_lines:
        truncated = "\n".join(lines[:max_lines])
        return f"{truncated}\n\n... Output truncated ({len(lines)} total lines) ..."
    return output
```

The function keeps the first 100 lines by default and appends a notice with the total line count. Shorter output passes through unchanged.